`redacted_thinking` is a content block type in Claude API responses, distinct from `thinking`. The Claude Cookbook's Python streaming handler for extended thinking on Claude Sonnet 5.5 gives it a branch of its own. When a `content_block_stop` event closes such a block, the handler prints only the notice "[Redacted thinking block]" and no reasoning text. The block's type is recorded earlier from the `content_block_start` event of the `stream` opened by `client.messages.stream`.

```python
current_block_type = None
for event in stream:
    if event.type == "content_block_start":
        current_block_type = event.content_block.type
    elif event.type == "content_block_stop":
        if current_block_type == "redacted_thinking":
            print("\n[Redacted thinking block]")
```